After a week of practice calls for new hires, a training lead asks an engineer to write a cleanup script that removes the throwaway recordings from Zoom Contact Center. The engineer needs to know which permission the deletion calls fall under.

The answer is Zoom's classic OAuth scope `contact_center_recording:write:admin`, described as "Manage all contact center recording information". The Zoom plugin for Claude, in the `anthropics/knowledge-work-plugins` repository, lists its APIs in `classic-scopes.md`, and every one of them is a deletion: Delete a recording, Delete engagement recordings, Delete queue recordings and Delete a user's recordings. If the practice calls all went through one queue, Delete queue recordings is the matching call. No listing API appears under this scope, so a script that first looks up recordings would find those calls, such as List recordings, under `contact_center_recording:read:admin`.